**`NoBillingWorkspaceRole`**

`NoBillingWorkspaceRole` is a role type in the Claude platform's Workspaces API with four values. It matches the five-value `WorkspaceRole` type, which lists all workspace roles, except that `"workspace_billing"` is absent.

```
NoBillingWorkspaceRole = "workspace_admin" or "workspace_developer" or "workspace_restricted_developer" or "workspace_user"
```

The admin, developer, restricted developer and user roles therefore appear in both types, while the billing role belongs only to `WorkspaceRole`.